In Anthropic's doc-coauthoring skill (anthropics/skills on GitHub), the "info dump" follows the initial questions of the Context Gathering stage. Claude encourages the user to share all their context without worrying about organizing it. The skill suggests requesting background on the project or problem, related team discussions or shared documents, why alternative solutions aren't being used, organizational context (team dynamics, past incidents, politics), timeline pressures or constraints, technical architecture or dependencies, and stakeholder concerns. Users can write stream-of-consciousness, point to team channels or threads, or link to shared documents.